**Q: Our workflow has a usual pattern, but the details shift a bit with each setup. Prose instructions feel too loose and a locked-down script feels too tight. Is there something in between?**

A: There is. The skill-creator skill in Anthropic's financial-services repository calls it medium freedom, the level between high freedom (text-based instructions) and low freedom (specific scripts with few parameters). Medium freedom takes the form of pseudocode or scripts with parameters. The skill-creator skill recommends it when a preferred pattern exists, when some variation is acceptable, or when configuration affects behavior. Your description, a usual pattern with details that change by setup, matches those conditions.